A front-end developer named Tomasz has wired Claude's clarifying questions into his onboarding wizard with the TypeScript Claude Agent SDK. Each option reaches his code with a short name and a sentence of explanation and nothing visual, so he has started hand-building mockups for every answer that Claude might offer.

He can drop that workaround by turning on HTML previews for the `AskUserQuestion` tool, the tool through which Claude asks multiple-choice clarifying questions. One entry in the options passed to `query()` enables them:

```ts
toolConfig: { askUserQuestion: { previewFormat: "html" } }
```

This setting adds `opt.preview` to the options, holding an HTML fragment that his interface can render as a card. Without the setting, options only have `label` and `description`, which is exactly what Tomasz was seeing. The AskUserQuestion HTML previews demo in anthropics/claude-agent-sdk-demos uses the same line in its server code.